List Mode, the part of the Common Room plugin's prospect skill that qualifies emails, LinkedIn URLs or domains supplied by a seller, includes a rule for long inputs. It reads: "Large lists: work in batches of 25 and report progress." Claude is therefore expected to process such a list 25 rows at a time and to tell the seller how far the work has come.